A platform that serves many tenants through Claude's Skills API needs each tenant's uploaded Agent Skills walled off from the others. Custom Skills carry no end-user, conversation or session scope, so placing several tenants together exposes their Skills to any key with access. Hard isolation comes from giving every tenant a separate workspace, because the workspace is where the boundary for custom Skills lies. Where access is governed by cloud IAM (Claude Platform on AWS, or Claude Models on Google Cloud, Anthropic managed), check the IAM behavior first.